**Q: Hierarchy check. Parent, organization, workspace: what contains what in Claude?**

Working from the outside in, there are three layers:

1. **Parent organization.** A company with Claude Enterprise normally has one. It holds linked organizations.
2. **Linked organizations.** Each is either a Claude Enterprise organization (for Claude apps such as claude.ai) or a Claude Console organization (for building with the Claude API).
3. **Workspaces.** These sit inside a Claude Console organization, which has a default workspace and any others that you add.

A workspace is therefore two levels below the parent, reached through its Claude Console organization. One exception applies to the top layer: a Claude Console organization can also stand alone, with no parent above it.